`CLAUDE_CODE_MCP_TOOL_IDLE_TIMEOUT` (Claude Code v2.1.187 or later) replaces the per-transport defaults for how long an MCP tool call may go without a response or progress notification. Those defaults are 300000 milliseconds (5 minutes) for network servers and 1800000 milliseconds (30 minutes) for stdio servers, which were exempt before v2.1.203. A value of `0` disables the idle check. Anything else below 1000 is raised to one second, and the value can't exceed the effective `MCP_TOOL_TIMEOUT`. IDE servers and SDK in-process servers aren't subject to it.

```bash
export CLAUDE_CODE_MCP_TOOL_IDLE_TIMEOUT="0"
claude
```